Whatever Claude reads and writes during a session arrives at Anthropic, the session's transcript being one example, and routing outbound traffic through an organization's own network doesn't change that. Anthropic can additionally retain network events for proxied requests, on a best-effort basis, when they come from Claude Tag sessions or from sessions and routines that those start. The proxy concerned is the self-hosted Agent Proxy, which is in public beta and serves self-hosted environments.